Repository permissions, branch protection rules and required checks are the kinds of controls to use when there is an action Claude must not take. They sit outside the conversation, which is the point. A rule typed into a Slack message only becomes part of Claude's working context, where forgetting or overriding it is possible. So a constraint in a Claude Tag task, such as an instruction not to touch the billing module, steers Claude and does not stop the action.